Adding an app to a provisioned Cardputer-Adv does not require flashing the device again. What it needs is the port that `detect.py` gave the last time it ran, a value such as `COM3`, `/dev/ttyACM0` or `/dev/cu.usbmodem1101`. According to the `cardputer-buddy` skill of Anthropic's cwc-makers plugin, that value replaces `<PORT>` in a call that sets `--src buddy` and runs the script `install_apps.py`:

```bash
python3 onboard/scripts/install_apps.py --port <PORT> --src buddy
```